Manual mode in the Claude tab of Claude Desktop on 3P, version 19.39161.1 or later, asks the inference provider to review Claude's shell commands and the sub-agents that Claude starts. This happens even where `autoModeEnabled` is `false`. A scheduled task's runs are included, and so is a chat where advanced file analysis is on. No Claude Desktop setting turns the review off. Each request of such a session describes the session to the provider, with details such as folder paths and a user name.